**Two source types that both say "default"**

The types `default` and `slack_default` appear in the `sources` object of a Claude Tag API channel read, and they report opposite situations. `slack_default` points to a value that your organization chose in its Slack defaults, the organization-wide values set in claude.ai. `default` means that no level (channel, workspace or Slack defaults) sets the value, so the built-in one applies.

```json
"instructions": [{ "type": "slack_default" }],
"environment_id": { "type": "default" }
```

The API is a beta for Claude Enterprise organizations only.